**Q: I'm new to Claude Code and hook configuration looks like a lot of work. I just want Claude to keep going until some condition is met. Is there an easier way?**

Use the `/goal` command. It is built into Claude Code as a shortcut for a session-scoped, prompt-based `Stop` hook. A `Stop` hook runs when the main agent has finished responding and can make Claude continue, and prompt-based means the handler is an LLM prompt rather than a shell script. With `/goal`, Claude keeps working toward the condition and you write no hook configuration at all. Keep its scope in mind: the hook that `/goal` stands in for belongs to the session in which you use the command.